**Reading the allowlist from an unlisted address**

A script running on a machine whose IP address falls outside an organization's allowed ranges gets `403` when it calls `GET /v1/organizations/ip_allowlist`, the beta Get IP Allowlist endpoint of the Claude API. This happens while the allowlist is enforced and contains a range. In the response body, the `error.details.error_code` value for an enforced list and a request from an outside address, or from an address that is unknown, is `ip_not_in_allowed_range`.